**Q: To save money I was going to drop `fallbacks` after turn one of a chat, since the switch already happened. Good idea?**

Keeping it is the cheaper choice. Server-side fallback (Claude API beta, header `server-side-fallback-2026-07-01`) retries a refused request on another model, and sending `fallbacks` again on later turns lets sticky routing skip the first model. A skipped attempt isn't billed, so you avoid paying for a try that is likely to be declined. Declined attempts can cost money: one that declines partway through its output is billed, and one that declines before any output is billed in the billed categories. Note that a turn served by sticky routing gets no fallback credit.